# Voice and look: two defaults of Claude Opus 4.8

A default is what a model produces when the prompt leaves a choice open. Claude Opus 4.8 has a recognizable default in prose and another in visual design, and a product with its own brand should check both.

## Prose

Style on long-form writing might shift with any new model. Claude Opus 4.8 leans toward a direct, opinionated manner. It keeps validation-forward phrasing (wording that leads by affirming the reader) to a minimum, and it uses emoji sparingly. A product that relies on a specific voice should re-evaluate its style prompts against this baseline. Where the product voice is warmer or more conversational, an added instruction can ask for it:

```text
Use a warm, collaborative tone. Acknowledge the user's framing before answering.
```

## Visual design

Claude Opus 4.8 has strong design instincts and a consistent house style, which appears in slide decks as well as web UIs. It has four elements:

| Element | Default |
|---|---|
| Background | Warm cream or off-white, about `#F4F1EA` |
| Display type | Serif: Georgia, Fraunces, Playfair |
| Emphasis | Italic word-accents |
| Accent color | Terracotta or amber |

Whether this look helps depends on the brief. It reads well for editorial, hospitality, and portfolio work, such as a magazine feature, a hotel site, or a photographer's gallery. It is a poor fit for dashboards, dev tools, fintech, healthcare, or enterprise apps.

Consider a budgeting app with a friendly coaching assistant. It meets both defaults at once: the assistant's replies may arrive more direct than the brand wants, and a generated screen may arrive in cream and serif, a look that suits fintech poorly.